A Claude API stream can start normally and then stop delivering data. The Anthropic C# SDK doesn't wait forever in that situation: unless configured otherwise, a stream that has started fails once 5 minutes pass with no data. An application that wants a different limit, or none at all (expressed as `Timeout.InfiniteTimeSpan`), can set it on the client or in `WithOptions`. The example removes the limit for one call, with `parameters` as a `MessageCreateParams`:

```csharp
var stream = client
    .WithOptions(options => options with { StreamIdleTimeout = Timeout.InfiniteTimeSpan })
    .Messages.CreateStreaming(parameters);
```

The option responsible is `StreamIdleTimeout`.